**Can I call my skill "Codebase_Onboarding"?**

*That's how my team names everything. Will it work as the name of an Agent Skill in Claude Code?*

That name breaks the naming rules. The `name` field in a skill's SKILL.md frontmatter (the YAML block at the top of the file) accepts lowercase letters, numbers and hyphens only, so capitals and underscores are out. It can be at most 64 characters long. The field is required, since it identifies the skill, and it should match the name of the directory that holds the skill.

For your case, name the directory `codebase-onboarding` and write:

```yaml
name: codebase-onboarding
```